**Model setting versus effort level in Claude Code: a comparison**

Two Claude Code settings appear to "make the answer better," in the words of Lydia Hallie's claude.com article of July 7, 2026, "Choosing a Claude model and effort level in Claude Code." Users tend to bring one assumption to each: that larger models like Claude Fable 5 give smarter output than Claude Sonnet, and that a higher effort level means Claude thinks longer before answering. Hallie calls the first assumption accurate, stating that Anthropic's largest models are more capable according to industry-standard benchmarks. The second is incomplete, because effort means more than "thinking time."

| | Model setting | Effort level |
|---|---|---|
| What it selects | The set of frozen weights (the numbers fixed in training) that handles the request | How much work Claude does on the request overall |
| What follows from it | The overall capability range and the cost of each output token | Length of thinking, number of files read, tools used, amount of verification, and how far a multi-step task goes before a check-in |
| Relation to token count | Does not decide how many tokens get generated | Governs how much work Claude decides to do, which makes the count vary |

The two ends of the effort range feel different in a session. With effort set higher, Claude reads files, runs tests and double-checks more before returning to the user. With effort set lower, it would rather ask the user for more context than spend tokens working something out alone.

One prompt sent to one model can therefore produce very different numbers of tokens. The model fixes the price per output token, while the quantity depends on the work Claude takes on.